**Q: Zoom tool for Claude, pixel coordinates. What goes in the prompt?**

State each image's dimensions and the coordinate convention, so that Claude knows which pixel space it is working in. The Claude Cookbook zoom-tool notebook (Python) puts a text block before every image, for example `Image 0 (1325x777 pixels):`. The dimensions come from the view, meaning the pre-resized copy that is sent to Claude:

```python
for i, view in enumerate(views):
    content.append({"type": "text", "text": f"Image {i} ({view.width}x{view.height} pixels):"})
```

In that loop, the image block for each view is appended right after its label. A final text block carries the question and includes the sentence "Coordinates are absolute pixels with the origin at the top-left corner." The same block tells Claude to use the zoom tool to examine any detail that is too small to read confidently.